When a team wants Claude in Claude Tag to reach its knowledge and documents, two connection guides apply. Drive, Calendar and Gmail are all set up through the one Google guide, and the other guide is for Notion. The admin should connect an account dedicated to Claude and keep personal logins out of it, since anything that account can reach becomes available to all members of the channels where the connector applies.